**Q: Can I use my API key to invite members through the Claude Admin API?**

By default, no. In a Claude Console organization, inviting someone (`POST https://api.anthropic.com/v1/organizations/invites`) is a sensitive action: a request that can change who has access, weaken the organization's protections, or move its data. No type of API key can perform sensitive actions under the default configuration, and a request sent with one gets a 403 with the error code `api_key_sensitive_actions_disabled`.

Send the invite with an access token that has the `org:admin` scope. Such a token is short-lived, which limits the harm from a leak. Also unset `ANTHROPIC_API_KEY`, because the SDK and the `ant` CLI send the key when both a key and a token are set.